**The Claude API returned a 503 whose body said `overloaded_error`, yet my Java `OverloadedException` handler didn't fire. Isn't the exception chosen from the type in the body?**

It isn't. Anthropic's SDKs pick the error type from the HTTP status and the error code, not from `error.type` in the JSON body. `OverloadedException` is for status 529. A 503 labeled `overloaded_error` is treated as a 5xx, which in Java means `InternalServerException`.

If you want to branch on `error.type` regardless of status, read it from the error:

| SDK | Accessor |
| --- | --- |
| Python, TypeScript, Ruby | `type` |
| C# | `Type` |
| Go | `Type()` |
| Java | `type()` |
| PHP | `getType()` |
| Rust | `error_type()` |

In Java, `type()` returns an `Optional`, and in Ruby the value is a symbol.